Omission of `workflows` has no single meaning on the `multiagent_20261001` type in Claude Managed Agents (beta); the kind of request decides. The field controls dynamic workflows, through which an agent starts workflow runs. A request that creates an agent of this type, or switches an agent to it, enables workflows when the field is absent. An update to an agent that was earlier given `workflows: {"type": "disabled"}` behaves differently: with the field absent, workflows remain off. Absent is not the same as `null`, which enables them in an update.